A release manager froze a shared library so that Claude Code could consult it but not change it. Her tracking script then flagged the repository as removed, which looked like the wrong outcome.

The script reads `ccr_agent_proxy_profile_updated` activities from the Compliance API feed (`GET /v1/compliance/activities`). These record edits to a Claude Code agent proxy profile, a reusable bundle of access policy. In each `github_access_changes` entry, `read_only_repo_ids_added` lists the numeric GitHub repository IDs that became read-only: the profile can now read them but not write to them. At most 100 IDs are included.

A repository the profile could write to before also appears in `repo_ids_removed`, unless the access mode was "all". Her downgrade therefore shows in both places:

```json
{ "repo_ids_removed": [501234], "read_only_repo_ids_added": [501234] }
```

The script should treat an ID found in both lists as downgraded to read-only.